A manufacturer's provisioning script tries to list channels in a plant's Slack workspace and gets `404`. The company's Enterprise Grid, Slack's grouping of several workspaces under one company, is actively connected, and no other organization has connected that workspace.

The Claude Tag API, in beta for Claude Enterprise organizations only, behaves this way for a workspace owned only through a Grid until it is set up. Three requests return `404`:

* Filtering List Slack Workspaces by the workspace's Slack ID
* Listing its channels
* Looking up a channel in it that isn't set up

The script can still proceed. Calling Set Up Slack Channel with Slack's own workspace and channel IDs sets up the channel, and it also sets the workspace up with no settings. From then on the API treats the plant's workspace like any other.